So that a later run can continue unfinished restocking work, Anthropic's StockPilot inventory workshop asks Claude for three things whenever a single pass does not cover all the at-risk products: a count of SKUs handled, a count of SKUs still outstanding, and the list of outstanding SKU IDs. The instruction closes the prioritization rules of the reorder-policy skill in the `anthropics/cwc-workshops` repository.